The Claude Tag settings `instructions`, `model`, and `environment_id` are locked against most manual edits when read-only mode is on. For `instructions` and `model`, the one permitted case is a change made in Slack on a group direct message. For `environment_id`, the environment setting, a change goes through only when it starts or stops the use of a self-hosted runner pool. These names belong to the Claude Tag API, a beta limited to Claude Enterprise organizations.